A QA engineer on Windows configured Claude Code to use her preferred shell and adjusted whether Claude reacts to quick commands she runs herself. In the desktop app, her commands run in PowerShell anyway, and Claude comments on the output every time.

Both behaviors are expected in a local session of Claude Desktop's Code tab, where she runs a command by typing it after `!`. The `defaultShell` setting doesn't pick the shell there; the app does. It uses PowerShell on Windows, and the user's login shell on macOS and Linux. The `respondToBashCommands` setting makes no difference either: Claude responds to the output of `!` commands whatever its value. In practice she writes her `!` commands for PowerShell when in the Code tab. Both keys still apply in the terminal, so she can leave them set.